**Removing one member or all members from a Zoom Phone call queue**

Taking one person out of a Zoom Phone call queue means DELETE on `/phone/call_queues/{callQueueId}/members/{memberId}`, the operation `unassignMemberFromCallQueue`. Without the `memberId` segment, DELETE on `/phone/call_queues/{callQueueId}/members` unassigns every member, which is `unassignAllMembers`. That shorter path also adds members with POST (`addMembersToCallQueue`) and lists them with GET (`listCallQueueMembers`). The Zoom plugin in Anthropic's knowledge-work-plugins repository records these calls under Call Queues in its Zoom Phone API reference.